Updating a Claude plugin that is already in an organization's library, on Team and Enterprise plans, means publishing it again with "Publish to org." A published plugin is managed by the organization, and the new version passes through the same review as the first. Until the update is approved, everyone who uses the plugin remains on the version that was approved earlier.